A production supervisor asks why hundreds of parts should be treated as suspect when inspection found only three bad ones. The sample nonconformance report (NCR) in the NCR contract of the claude-for-manufacturing plugin, from the anthropics/claude-plugins-official repository, illustrates that case with made-up data. It records `qty_found: 3` but scopes the suspect quantity to the whole lot:

```yaml
qty_suspect: 480
qty_suspect_is_minimum: false
scope_basis: lot
scope_reasoning: "All 480 parts on WO-88201 were machined from LOT-77219 on one setup with no intervening tool change, so the whole lot is suspect until sampled. The 3 found were a first-article recheck, not a full inspection."
```

Two points carry the reasoning. Every part came from one lot on one setup with no tool change in between, and the three turned up in a first-article recheck rather than a full inspection. The contract's principle is that if the cause could have affected the whole run, the whole run is suspect until proven otherwise.